**Data Processing Addendum and the Claude Science desktop app**

The Data Processing Addendum governs how Anthropic processes data from the Claude Science desktop app for Team and Enterprise organizations. That data is encrypted at rest and in transit. Model-call logs, meaning Anthropic's records of the app's requests to Claude, follow Anthropic's commercial data retention policy, including its longer retention for content that automated trust and safety systems flag or that the law requires Anthropic to keep. Access to the standalone app ended on December 16, 2026 (January 8, 2027 for Enterprise), and Claude Science is now in Claude.